**Manual updates work, but "Cannot access repository" appears**

A GitHub-synced plugin marketplace in a Claude Team or Enterprise organization may update fine by hand and still report "Cannot access repository. Ensure the repository exists and the Claude GitHub App is installed." If GitHub displays "Claude is requesting updated permissions," the installation is an older one, and a repository or organization admin needs to approve Webhooks (Read & Write). If you lack admin rights on the repository, have them upgraded or ask a repository admin to enable the toggle. Both causes trace to the webhook created by "Sync automatically."